**What Claude Skills are good for**

Skills, the custom instructions for Claude written in a SKILL.md file, have three strengths according to Anthropic's guide to creating them: they encode institutional knowledge, they standardize outputs, and they handle complex multi-step workflows. Without a skill, such workflows would need repeated explanation or investment in a custom agent. An author can write a skill manually or use Anthropic's skill creator template. The guide recommends building the SKILL.md file from the template and tailoring it from there.